Before his small consultancy links its accounting software to Claude, an IT contractor is asked to write down how many operations the link exposes and how they are organized.

For the FreshBooks connector for Claude, the marketplace listing shows 20 tools in three groups. The group is the prefix before the double underscore in each tool name. The `accounting-reports` group has five tools, such as `accounting-reports__get_balance_sheet_report`. The `accounting` group has fourteen, made up of six "get" tools and eight "list" tools, such as `accounting__get_client` and `accounting__list_clients`. The `business-profile` group has only one:

```
business-profile__list_businesses
```

Five, fourteen and one add up to 20. The contractor can also note that the listing describes the connector as read-only.